**From Literature Search to Final Document: The Closing Sequence**

The Intuition Pumps workflow in the scientific-problem-selection skill of Anthropic's Bio-Research plugin helps scientists generate research ideas. After ideas have been produced and checked against common traps, the skill gives Claude the following instructions, in order.

**Phase 4, Literature Integration: questions first.** The aim is to ensure that the idea has appropriate scope and hasn't been thoroughly explored. Claude is told to ask the user for 2-3 key questions or gaps the idea addresses. It is also told to ask what should be searched in PubMed to understand the current state of the field, identify related approaches, and find empirical knowledge from adjacent domains.

**Phase 4, continued: the search.** The skill assigns PubMed four jobs:
- assessing how general or specific the problem is;
- identifying relevant methodological advances;
- finding analogous systems or approaches in other fields;
- determining the degree of competition.

**Phase 5, Idea Refinement and Output.** Claude is to help the user through four steps:
1. Crystallize the idea by stating the biological question, the technical approach and what is novel about the angle.
2. Articulate fixed versus floating parameters: what must remain constant, and what can be flexible if obstacles arise.
3. Identify key assumptions, asking what must be true for the project to work and which assumptions concern biology versus technology capabilities.
4. Sketch alternative paths, naming a Plan B in case the primary approach fails and asking whether the project can be designed to succeed regardless of outcome.

**Deliverable.** At the end, the skill tells Claude to produce a 2-page Problem Ideation Document. Page 1 covers the core idea and page 2 holds the critical analysis.